A shell script that offered a weather tool to the Claude Messages API has to notice when it owes the API a result. It can filter the response's `content` array by block type with `jq`:

```bash
echo "$response" | jq '.content[] | select(.type == "tool_use")'
```

A match supplies the tool in `name` (such as `get_weather`), the arguments in `input` (such as `{"location": "Paris"}`) and the call's identifier in `id` (such as `toolu_abc123`). The block that prompts the caller to send a result back is `tool_use`.